A text-adventure game tells the narrator each turn how many moves the player has left. To avoid stale counts, the developer inserts the note, then strips it from the history on the next call. Cache hits on the Claude API suffer, since deleting earlier content alters the prefix that prompt caching matches byte for byte.

Use a turn-scoped system message. It carries `clear_at: "next_user_message"` and stays in the transcript; the game never deletes it.

```json
{"role": "system", "content": "The player has 7 moves left.", "clear_at": "next_user_message"}
```

This is a beta feature behind the header `mid-conversation-system-clear-at-2026-08-21`. It works on the models that accept mid-conversation system messages: Claude Opus 5, 5.6, 5.5 and 4.8, Fable 5, 5.1 and 5.2, Mythos 5, 5.1 and 5.2, Sonnet 5.6 and 5.5, and Haiku 5.5.